**Where do Business Associate Agreements fit with Enterprise Frontier Safeguards on Amazon Bedrock? Does it matter who the agreement is with?**

It does, and two separate rules apply. A Business Associate Agreement (BAA) with your cloud provider changes nothing about protected health information (PHI): traffic that includes PHI must stay out of Enterprise Frontier Safeguards (EFS), whether or not that agreement exists. A BAA with Anthropic has a wider effect. When your company holds one, your organization can't currently get EFS on Amazon Bedrock at all. So a company with only a cloud provider BAA must keep PHI off EFS, while a company with an Anthropic BAA has no access on this platform for now.